**I only care about the auth result in my Zoom Meeting SDK Windows listener, but I gather I still have to override every method of `IAuthServiceEvent`. True?**

True. The Windows Meeting SDK skill in the partner-built Zoom plugin (Anthropic's knowledge-work-plugins repository) says all 6 pure virtual methods must be implemented. One is `onAuthenticationReturn`, which receives the authentication result. The skill's example gives the other five empty bodies and wraps `onNotificationServiceStatus` in `#if defined(WIN32)`:

```cpp
void onLoginReturnWithReason(LOGINSTATUS ret, IAccountInfo* info, LoginFailReason reason) override {}
void onLogout() override {}
void onZoomIdentityExpired() override {}
void onZoomAuthIdentityExpired() override {}
#if defined(WIN32)
void onNotificationServiceStatus(SDKNotificationServiceStatus status, SDKNotificationServiceError error) override {}
#endif
```